# Worked example: work and personal accounts side by side in Claude Code

Maya uses Claude Code with a personal account and has just received a work account. She wants both signed in at the same time.

Her first idea is to type `/logout` at the Claude Code prompt whenever she switches. That does let her re-authenticate, but it leaves the account she logged out of signed out. It also resets the first-launch setup state, so the following `claude` run repeats login and setup.

The better fit is one configuration directory per account. The `CLAUDE_CONFIG_DIR` environment variable, set when `claude` starts, selects the directory. Every directory holds its own settings, its own session history, and its own claude.ai login or API key.

**Step 1.** Maya uses Zsh, so she adds an alias to `~/.zshrc`. A Bash user would put the same line in `~/.bashrc`.

```bash
alias claude-work='CLAUDE_CONFIG_DIR=~/.claude-work claude'
```

**Step 2.** She opens a new terminal and runs `claude-work`. On this first run, Claude Code walks her through login and setup for the new directory, and she signs in with the work account.

**Result.** From then on, `claude-work` starts Claude Code with the work account, and plain `claude` still uses the personal one.

**The exception.** This arrangement fails for two Claude Console sign-ins made without an API key. Claude Code saves that kind of sign-in outside the configuration directory, so giving each one a separate directory doesn't keep them apart.